Pasting snippets into a browser gives a web-based chatbot those snippets to analyze. A developer adopting agentic coding, in which an AI agent completes whole tasks on its own, can instead use a tool that runs in the terminal or IDE and can both read and modify the full codebase. Anthropic's claude.com article on the benefits of agentic coding describes Claude Code this way and, in Anthropic's own assessment, ranks it as the most comprehensive option for developers making that move.